Plain language is the first of Anthropic's rules for vulnerability reports in "Preparing your security program for AI-accelerated offense." The reporter should state the bug and its impact plainly. Anthropic sets the standard this way: "A maintainer should be able to understand what is wrong and why it matters from the first paragraph, without running anything." The rule applies to findings reported upstream to open-source projects, dependencies or vendors.